MongoDB Atlas is a plugin listed in the Claude marketplace on claude.com. Its listing summarizes it in one line: "Manage MongoDB Atlas resources and read & write cluster data". Once the plugin is added to Claude, a user can manage Atlas and query the data held in a cluster directly through Claude. The plugin therefore covers two kinds of work: administering Atlas resources such as clusters and projects, and reading or changing the data stored in those clusters.